`next.origin.isOrganizations` tells Claude Code's `hipaa-default` mod, a plugin for organizations under HIPAA, whether a call comes from the organization's own code, and such code passes the mod's rules. One case is a settings hook known as the organization's. A hook whose owner could not be told gets no such pass and is refused like a person's or a repository's. Passing the mod is not the last check: a connector the organization blocked still refuses these calls at its gateway.